A warehouse supervisor no longer wants one particular brand to get the purchases from her Walmart account. She has also stopped using her Target account and wants it unhooked entirely, but she is wary of cutting off the wrong thing by accident.

The Subtotal: For Shoppers plugin in the Claude marketplace supports both actions. A user can stop a brand from receiving an account's purchases, or disconnect an account. The first is aimed at one brand's access to an account's purchases, and the second at the linked account itself. The plugin's listing says Claude asks the user to confirm these actions first.

She tells Claude which brand should stop receiving her Walmart purchases and confirms when asked. She then asks Claude to disconnect the Target account and confirms that as well.